`attributes` is an optional body parameter of the Claude API's beta Update Federation Rule endpoint, typed as a map of strings or null. It is meant to replace the CEL expressions, in the form `{name: expr}`, that extract named values from claims, and sending null clears them. The parameter is not yet supported: any non-empty value is rejected with 400.